**We maintain one Claude agent in TypeScript and another in Ruby. Can the wait tool declaration be nearly identical in both?**

Yes. In both SDKs, the wait tool for async tools on the Claude Messages API is a plain object with three keys: the type `wait_20261101`, the name `wait`, and `max_wait_seconds`. Claude calls this tool when it has nothing else to do or say until a running call's result arrives, and your application answers the call.

TypeScript, as an element of an `Anthropic.ToolUnion[]`:

```typescript
{ type: "wait_20261101", name: "wait", max_wait_seconds: 600 }
```

Ruby, as an entry in `tools`:

```ruby
{type: "wait_20261101", name: "wait", max_wait_seconds: 600}
```

The key stays snake_case in TypeScript as well. The value is the longest single wait: the API tells Claude the limit, and your code applies it.